Deciding which Mailchimp problems to fix first is the purpose of one skill in the Claude marketplace plugin Mailchimp Skills – Automations.app. It puts audience, campaign, deliverability and automation fixes in priority order after auditing the account. The inputs for that audit, per the plugin's listing, are sanitized reports or user-provided settings. The skill that does this is `mailchimp-account-audit`.